**Fixed-version review of skills and plugins**

Fixed-version review means that a reviewer in a Claude Team or Enterprise organization sees exactly the version of a skill or plugin that was submitted. The author remains free to keep editing their own copy while the request is open or after it is approved. Those edits stay out of the organization until two things happen: the author submits a new version, and that version is approved.